`harness-verify` is the fifth and last stage skill in Harness Loop by Thinh Le, a Claude marketplace plugin for AI coding agents. It is used after review, and also per slice as slices land. The skill cross-reads every seam from both sides and runs the project's own checks, and its work ends in a single verdict.